**Is a failed Claude GitHub App link a permissions issue?**

When the Claude GitHub App won't link to a Claude organization, GitHub permissions look like the natural suspect. They are not the cause if the organization has zero data retention enabled for Claude Code. To complete the link, Anthropic would have to keep a stored record of the organization's GitHub connection, and keeping it is not permitted under zero data retention (ZDR). The failure is therefore a ZDR restriction.